The API surface of Claude Opus 4.8 is identical to that of the older Claude Opus 4.7. Both support adaptive thinking only, and both have sampling parameters and `budget_tokens` (the manual thinking budget) removed. A 4.7 to 4.8 upgrade on the Claude API therefore brings no new breaking changes. It consists of changing the model ID and re-tuning prompts. The new ID is:

```
claude-opus-4-8
```